No extra storage is created when a Claude API conversation on `/v1/messages` reports a tool call as unfinished, provided the conversation is not on a message thread (`thread`). Placing it on a thread changes that: threads are not eligible for zero data retention (ZDR), and the thread's own retention then covers everything, running calls among it. This behavior belongs to async tools, that is, the wait tool or `status: "running"` tool results. They are rated ZDR eligible for Legacy ZDR and the beta EFS ZDR, but HIPAA readiness excludes them.